`fingerprint` is a string field of `BetaTunnelCertificate`, the object representing a CA certificate attached to a tunnel in the Claude API's Tunnels API (research preview). Its value is the SHA-256 fingerprint of the certificate's DER encoding, written as lowercase hex. Create Tunnel Certificate includes it in the object that it returns after registering a certificate.